Priya runs releases for a small online bookshop. Twice now a bad deploy has left the site broken while she hunted for the old version by hand, and she wants her Claude Code slash command to undo a failed release on its own.

The command-development skill in the plugin-dev plugin (repository anthropics/claude-plugins-official) covers this in its advanced-workflows.md reference, under "Rollback on Failure". The command uses the !` syntax, which runs bash, to note the previous version first. It then deploys, and a non-zero exit status triggers the rollback and sends her to the logs:

```markdown
---
description: Deployment with rollback
---

# Deploy with Rollback

Saving current state for rollback...
Previous version: !`current-version.sh`

Deploying new version...

!`deploy.sh`

if [ $? -ne 0 ]; then
  DEPLOYMENT FAILED

  Initiating automatic rollback...
  !`rollback.sh`

  Rolled back to previous version.
  Check logs for failure details.
fi

Deployment complete.
```

The three script names are example placeholders, and Priya swaps in her own.